**`GH_TOKEN` for the GitHub CLI on a self-hosted runner**

`GH_TOKEN` is the credential that the GitHub CLI uses when it is installed in a Claude Code self-hosted runner image for sessions to call. Self-hosted environments are in public beta on Team and Enterprise plans. The runner's wrapper script should mint the token per session, for the session's creator, with a short lifetime and the least scope that works. `gh` then gets whatever access the token grants. Its traffic goes outside Anthropic-managed git, so allow egress to `api.github.com`. Behind a self-hosted Agent Proxy, the token doesn't give `gh` access to github.com.